**Questions and answers on the Informatica Catalog Discovery plugin for Claude**

*What exactly is Informatica Catalog Discovery? I saw it in the Claude marketplace and couldn't tell what kind of thing it was.*

Informatica Catalog Discovery is a plugin listed in the Claude marketplace on claude.com, and under the hood it is an MCP server. Its job is to let AI agents discover and explore enterprise data assets held in Cloud Data Governance and Catalog, which the listing abbreviates as CDGC. The listing calls the server "the AI agent's gateway to discovering and exploring enterprise data assets within Cloud Data Governance and Catalog (CDGC)." The marketplace page offers an "Add to Claude" button for it, so it is something you add to Claude to give an agent a route into that catalog.

*I'm guessing my agent has to know the exact keywords to find anything in the CDGC catalog through this plugin. Is that right?*

No, keywords are only one of the two options. According to its Claude marketplace listing, the Informatica Catalog Discovery MCP server lets AI agents search the Cloud Data Governance and Catalog (CDGC) catalog either with natural language or with structured keyword queries. Searching is not the whole of it, either. The listing names two further abilities: agents can retrieve comprehensive metadata about an asset, and they can understand the relationships between data assets. An agent can therefore find assets by describing them in ordinary words, or by a structured keyword query when it has one.

*Why would I bother connecting an LLM to a data catalog at all? What does the Informatica plugin claim it gets you?*

The stated benefit is grounding. The listing for Informatica Catalog Discovery in the Claude marketplace says that its MCP server "enables LLMs to ground their responses in governed, accurate enterprise data context." The listing presents this as the result of the server's other abilities: letting agents search Cloud Data Governance and Catalog (CDGC), pull comprehensive asset metadata, and understand how data assets relate to one another. Keep in mind that this is the listing's own claim about the plugin, and that Anthropic says it cannot verify that a developer's tools will work as intended.

*Tools exposed by Informatica Catalog Discovery: just a search call and a details call, correct?*

Correct. The Claude marketplace page for the Informatica Catalog Discovery MCP server lists exactly two tools, `get_asset_details` and `search_assets`. Those two names sit alongside the listing's description of the server, which covers searching the Cloud Data Governance and Catalog (CDGC) catalog by natural language or structured keywords, retrieving comprehensive asset metadata, and understanding relationships between data assets. The page also cautions that Anthropic does not control which tools developers make available and cannot verify that they won't change, so `get_asset_details` and `search_assets` are the tools as listed.

*I'm new to plugins. Since Informatica Catalog Discovery is on claude.com, I assume Anthropic has verified that it works and that it'll stay the way it is?*

That assumption is mistaken. The Claude marketplace page for Informatica Catalog Discovery carries a warning that reads: "Only use plugins from developers you trust. Anthropic does not control which tools developers make available and cannot verify that they will work as intended or that they won’t change." So the choice of tools in this MCP server rests with its developer, and Anthropic makes no promise that those tools will behave as intended or remain the same over time. The page leaves the decision to you, based on whether you trust the developer behind the plugin.